**Using Fable 5 as an advisor in Claude Code**

Organizations with Fable access regained the choice of Fable 5 as an advisor when Claude Code 2.1.232 shipped on August 13, 2026. Two commands are involved. Usage-credits consent is handled by running `/model fable`, while the place where Fable 5 reappeared as an advisor option is the `/advisor` command.